**Letting a Managed Agents agent call your own code**

Suppose an agent needs an operation that only your application performs, such as a weather lookup. In Claude Managed Agents (beta), the agent sends out a structured request mid-session, your code carries out the work, and the result goes back into the session from your side. Claude decides the timing and manner of each call but never executes the operation. This mechanism is the custom tool, and it parallels the user-defined client tools of the Messages API, where the developer likewise defines operations and their return values.